Video that never shows up in a Zoom Video SDK web app, with no error to explain it, points to a call-order mistake. According to the partner-built Zoom plugin's reference for the SDK, the cause is requesting the media stream before the session join has finished. The lifecycle is strict: create the client, initialize it, join the session, and only then call `getMediaStream()`. In code, `join()` is awaited first:

```javascript
await client.join(topic, signature, userName, password);
const stream = client.getMediaStream();
```